An `allowRead` or `allowWrite` entry in a repository's settings stops counting once Claude Code's read block is in force for sandboxed commands. Those commands are shut out of your home directory and similar roots, yet they keep access to what Claude Code re-opens for them: the session temp directory, your working directories, worktrees that Claude Code makes in the session, and the parts of `~/.claude` they need, such as skills and plugins. The setting behind this behavior is `permissions.blockReadsOutsideWorkingDirectories`, which requires Claude Code v2.1.257 or later and reaches commands when sandboxing is turned on.